The person who looks after the computers at a school's design lab likes to know what a tool consists of before teachers start using it. A teacher has asked for a way to change 3D model formats through an AI agent, and he wants a list of the parts.

The 3D CAD Converter plugin in the Claude marketplace answers this under the heading "What's included," which shows two components. The first is Cad Converter, marked "Runs on your computer." The second is contenta-cad, which converts 3D CAD and mesh files with the 3D CAD Converter CLI, a command-line tool called `cadconvert`.

So his list has two entries, Cad Converter and contenta-cad. He also notes the platform: the plugin is described for a Windows PC, where it runs locally on the user's files.